**Surely Claude Managed Agents returns an error if I approve a custom tool call that's no longer open? I planned to rely on the status code.**

It doesn't. If an interrupt closes a custom tool call while someone is approving it, your `user.tool_confirmation` still returns HTTP 200. The status code looks the same for an open call and a closed one, so it can't decide whether you execute.

The difference shows on the event stream. The server echoes your `allow` there for a call that is still open, and a closed call's confirmation gets no echo. A client that real users depend on should send the confirmation, wait for the echoed `allow`, and only then run the tool and send its `user.custom_tool_result`.